**We run a big codebase spread over lots of repos, and I'm curious how far Zencoder's Claude-based agents have been pushed. Can they work across several repositories at once?**

Yes, according to Anthropic's Zencoder case study. It reports that Zencoder, which builds AI coding agents, used Claude to process more than a million lines of code across multiple repositories simultaneously. The case study also says the Claude Agent SDK helped Zencoder create agents with deep, multi-repository awareness, which it describes as agents that can understand architecture and track dependencies.